Three weeks after a hackathon, a developer at a wedding planning startup finds that the conversations from his throwaway seating-chart experiments can still be retrieved. He had assumed that each one would vanish as soon as the agent finished.

This is how Claude Managed Agents (beta, header `managed-agents-2026-04-01`) treats sessions. A session, the resource in which an agent runs, is stateful, and its transcript persists until you delete it. A finished job does not remove the transcript. That includes sessions in which the agent started a workflow run, meaning the execution of an agent-written program that runs many agents. To clear out the experiments, he has to delete them himself, and a cleanup step at the end of future test scripts would do the same work. On the related data-handling status, Managed Agents is not eligible for zero data retention, except for self-hosted Managed Agents under Legacy ZDR.